Claude Haiku 5.5 is the smaller Claude model that Anthropic recommends for content moderation when cost is a concern. Content moderation here means deciding whether user-generated content in an application, such as posts or comments, should be flagged. Model selection for this job starts with the size of the data, because the amount of text to be checked drives the spend. Anthropic calls Claude Haiku 5.5 an excellent choice in cost-sensitive cases because of its cost-effectiveness.